**Q: With Resumable Messages, I expected a fallback model to pick up mid-sentence where the text was cut off. Is that how it works?**

It isn't. When Resumable Messages is combined with `fallbacks`, the field for the Claude API's server-side fallback beta, the fallback model begins the interrupted text again instead of continuing it. Your display or storage logic should allow for that restart.

Some resumed requests get no fallback at all. If a request resumes after hitting `max_tokens`, or after the server timeout, no fallback runs on it even though `fallbacks` is present. Handle a safety-classifier refusal on those requests in your own code.